# For developers who already know custom content documents

Anyone who has used custom content documents in Claude's Citations feature already understands how `search_result` blocks are cited in the Claude Messages API. In both features the developer supplies a list of text blocks, and a citation points to a range of those blocks by index. The chunking habits learned in one feature apply to the other.

A `search_result` block represents one retrieved document. It has a single `source` (a URL or identifier), a single `title` and a `content` array. Making several passages of that document citable on their own takes no extra results: each passage becomes a separate text object in the array.

```json
{
  "type": "search_result",
  "source": "https://library.example.org/borrowing",
  "title": "Borrowing Rules",
  "content": [
    { "type": "text", "text": "Loans: Books may be borrowed for three weeks." },
    { "type": "text", "text": "Renewals: A loan may be renewed twice." },
    { "type": "text", "text": "Holds: Reserved items wait at the desk for five days." }
  ],
  "citations": { "enabled": true }
}
```

The text block is the smallest unit that can be cited, so Claude models such as `claude-opus-5-6` cite whole blocks and never a substring of one. With the layout above, an answer about renewals can point to the renewals sentence alone. Had the three rules been merged into one block, every citation of this result would return all three as `cited_text`, whichever rule the answer used.

Two conditions deserve attention. The `citations` setting is off unless it is enabled explicitly, and it must be the same on every search result in the request. Managed Agents accepts `search_result` blocks only in tool results, and its `agent.message` events don't include citations.